Time, Effort, and Resources are the baseline costs of making a piece of creative work, and Claude Academy's "AI Fluency for creative work" groups them as Production Constraints. The way technology acts on these costs is termed Technological Complexity. A creator who analyzes both together is using the tool that the course names the Production Lens.